The `work` and `open` tools in KoalaFix deal with tasks and pending items on a software team. Through `work`, a user can claim a task, see overlapping work, finish the task or hand it to a teammate. Through `open`, a user gets a list of what is waiting on them or on the team, who owns each item and how it closes. KoalaFix is a shared memory connector listed in the Claude marketplace.